# Questions and answers: chats, projects and remote control machines in Claude Science

Remote control is the connection that links a server, lab machine or cluster to Claude Science over HTTPS. Several behaviors depend on which chat the machine is used in.

**Which machine does a new chat use?**
Claude asks to use the machine you used last. You can select **Allow**, or you can connect a different machine from **Add compute**.

**Where can I see my machines or remove one everywhere?**
Go to **Remote compute** at claude.ai/science. It lists your machines and gives the steps to disconnect one from all chats.

**Can code on my server use files I uploaded to a project?**
Yes, if it is a Linux machine connected with remote control and you are chatting in that project. Claude can copy the project's uploaded files to the machine so code there can use them.

**How do I use a remote machine in a chat I moved from the standalone Claude Science app?**
Ask Claude for the machine by name and select **Allow**. Consider the effect first: in most moved chats, the machine takes the place of your own computer, and there is no way to switch back. Starting a new chat in the same project lets you use both, and it is also the fix if the machine doesn't connect.

**Why can't Claude use Claude in Chrome in my chat?**
If the chat's only machine is connected with remote control, Claude in Chrome is unavailable there. It stays unavailable even after you disconnect that machine, so Chrome work needs a separate chat.